**We have a bunch of federation rules and I've lost track of who each one issues tokens for. How can I tell from the API?**

Retrieve the rule with the Claude API's beta Get Federation Rule endpoint, `GET /v1/organizations/federation_rules/{federation_rule_id}`, and read its `target` object. A federation rule mints an OAuth access token for its resolved target. In the example response, the target is a service account:

```json
"target": {
  "service_account_id": "svac_01SDCCSbTxrXDpWc1phhtcfK",
  "type": "service_account",
  "service_account_name": "service_account_name"
}
```

The `type` is `"service_account"`, the `service_account_id` begins with `svac_`, and `service_account_name` sits alongside it. To make the request, use an OAuth access token with the `org:admin` scope, because the endpoint does not accept Admin API keys.